# Migrating a Python MCP server from `uvx` to a lockfile for the Claude plugin directory

A plugin that starts its server with `uvx <package>==1.2.3` is blocked in the developer portal, where unpinned launcher packages are reported as **Can’t confirm which code runs** or **Can’t confirm which Python code runs**. `uvx` is a package launcher, meaning it downloads a package and runs it, and a PyPI version number isn't a pin: the project's owner can still add files to that release later.

Running PyPI packages is open to organizations with Verified status. It takes `uv run` with `--locked` or `--frozen`, plus a committed `uv.lock`.

1. Commit a `uv.lock` that holds a PyPI wheel for each package.
2. Strip `pyproject.toml` of `[build-system]` and `[tool]` tables, the `dynamic` field, and URL or path dependencies.
3. Delete the `# /// script` block from the script.
4. Remove other package files, such as `.python-version`, `.venv`, `requirements.txt`, `setup.py` or a `Dockerfile`.
5. Use this `.mcp.json` entry, keeping the option order and substituting your server name and script. Claude Code sets `${CLAUDE_PLUGIN_ROOT}` to the plugin's installation directory.

```json
{
  "mcpServers": {
    "my-server": {
      "command": "uv",
      "args": [
        "run",
        "--directory", "${CLAUDE_PLUGIN_ROOT}",
        "--project", "${CLAUDE_PLUGIN_ROOT}",
        "--frozen", "--isolated", "--no-dev", "--no-build", "--no-config", "--no-python-downloads",
        "${CLAUDE_PLUGIN_ROOT}/server.py"
      ]
    }
  }
}
```

If the plugin also launches an npm package, that one needs an exact version such as `npx -y <package>@1.2.3`, never a range or `@latest`. Packages run from hooks, skills and scripts need a lockfile too. Verified status doesn't waive findings marked **Blocking**, such as `node_modules` beside `package-lock.json` or conflict marks inside it.